A member's `type`, inside the `multiagent_20261001` block of a Claude Managed Agents (beta) agent, marks an exception to the usual merge in `agents.update()`. Normally a key that is omitted keeps its stored value. When the `type` sent for a member differs from the stored one, for instance `enabled` where `disabled` was stored, the member is replaced whole. Its `inline_agents` and `predefined_agents` therefore belong in that same request. The member sent below carries neither of them:

```json
{"multiagent": {"type": "multiagent_20261001", "workflows": {"type": "enabled"}}}
```